An internal admin tool at a car-rental company is written in Python, and its author wants a button that makes a damage-report Claude plugin mandatory company-wide and then logs the outcome.

The Anthropic Python SDK exposes this Plugins API call as `client.organization.plugins.installation_settings.update()`. The target goes first as a positional argument, and `"organization"` means the whole organization. The keywords `plugin_id` and `installation_preference` follow:

```python
client = anthropic.Anthropic()

setting = client.organization.plugins.installation_settings.update(
    "organization",
    plugin_id="plugin_01Hq3vX8kZcN2mB7pR4tY9wL",
    installation_preference="required",
)

print(f"plugin_id: {setting.plugin_id}")
print(f"installation_preference: {setting.installation_preference}")
```

The returned object carries `plugin_id` and `installation_preference`, which is what the log line needs. A group that has its own setting keeps it, since a group's value replaces the organization-wide one for its members.

The call needs an Enterprise Admin API key with `write:plugins`. It works for Claude Enterprise organizations only, excluding Claude Console organizations and those with HIPAA readiness enabled.